**Is there a record of when our org changed the rule about developers spinning up their own Claude Code environments on Anthropic's hosting?**

There is. The Compliance API's activity list, `GET /v1/compliance/activities`, reports it under the settings update type `claude_code_personal_environments_disabled`. That type records a change to the Claude Code organization setting that stops members from creating personal Anthropic-hosted environments.

Find it in the `updates` array of a `ClaudeOrganizationSettingsUpdated` activity:

```json
{
  "type": "claude_code_personal_environments_disabled",
  "current_value": true,
  "previous_value": false
}
```

The name ends in `_disabled` because the setting is a restriction on members. Both value fields are optional booleans that can also be null. Self-hosted environments have their own type, `claude_code_self_hosted_environments_enabled`.